# Isolating Claude Desktop sessions with Git worktrees

In the Claude Desktop app, Claude Code is the **Code** tab, and each conversation there is a session. Sessions can run in parallel, which raises the question of which files each one edits. Out of the box, the **Worktree** option is off, so Claude works directly in the project folder you selected. For a project that is a Git repository, you can turn **Worktree** on before the session starts. The session then gets its own Git worktree, which is an isolated copy of the project.

This isolation depends on Git being installed. Most Macs include it by default, and a quick check in Terminal settles the matter:

```bash
git --version
```

A printed version number means Git is present.

Desktop puts the isolated copies under the project itself, in `<project-root>/.claude/worktrees/`, unless you choose another directory. The setting that changes the location depends on the kind of session:

| Session type | Setting | Where it is |
| :- | :- | :- |
| Local | **Worktree location** | **Settings > Code** or **Settings > Claude Code** |
| SSH | **Worktree folder** | On the SSH connection |

Worktree branches can also be given consistent names. **Settings > Code** or **Settings > Claude Code** holds a **Branch prefix** setting, and Desktop adds its value to the front of every worktree branch name. When many sessions have each produced a branch, the shared prefix keeps the ones Claude created organized.